The owner of a tea shop wants a short poem on the counter display each morning, and her nephew is wiring it up in C#. He needs to know how to state which model to call, how long the answer may be, and what to ask.

In the Claude API C# SDK those choices go into a `MessageCreateParams` object. `Model` names the model, `MaxTokens` caps the output, and `Messages` holds the conversation, here one `UserMessageParam` with the prompt in `Content`. The object is then passed to `client.Messages.CreateStreaming`:

```csharp
var parameters = new MessageCreateParams
{
    Model = "claude-opus-5-6",
    MaxTokens = 64000,
    Messages = [new UserMessageParam { Content = "Write a haiku" }]
};

var message = await client.Messages.CreateStreaming(parameters).Aggregate();
```

The display only needs the finished poem, so `.Aggregate()` is enough. To show words as they arrive, he would instead read the stream once with `await foreach`.